A finance analyst at a logistics company pulls a report of members' spending caps and sees that Priya's cap comes from her seat tier. The row shows an ID starting with `spl_`, and he wants to know when that cap last changed.

The Claude Enterprise Admin API, in public beta for Enterprise organizations with usage credits enabled, can fetch that record. `GET /v1/organizations/spend_limits/{spend_limit_id}` returns one SpendLimit object, a limit configured at one scope level, including `created_at`, `updated_at`, `scope` and `amount`. The ID can come from the `spend_limit_id` of a SpendSummary (a member's report row) or from the response to a POST that set a limit.

```bash
curl "https://api.anthropic.com/v1/organizations/spend_limits/spl_01AbCdEfGhIjKlMnOpQrSt" \
  -H "x-api-key: $ANTHROPIC_ADMIN_KEY"
```

His Admin API key needs the `read:spend_limits` scope. An ID that isn't found in his organization returns 404.